**Q: I assumed Firetiger's deploy monitoring was a quick health check right after release and nothing more. Is that how it works in the Claude Code plugin?**

It lasts considerably longer than a quick check. With the Firetiger plugin's `/firetiger:monitor-deploy` command, the agent monitors health from 10 minutes to 72 hours after the deploy. Deployments are tracked by commenting `@firetiger` on pull requests (PRs). When the agent finds issues during that post-deploy window, it reports them directly on the PR, so the findings show up in the same place where the `@firetiger` comment was made.